The Agents group of the Model Context Protocol (MCP) community received its initial charter on 2026-08-04 as the Agents WG (Working Group). On 2026-10-16 it was converted to an Interest Group, which made it the Agents Interest Group. On that same date, its Tasks scope moved to the Tasks and Events WG.